**The `pr` object in the Claude Code status line JSON**

`pr` tells a Claude Code status line script about the open pull request, or GitLab merge request, for the current branch. It appears only while such a request is found and is removed when the request merges or closes. Merge request data requires Claude Code v2.1.234 or later. `pr.review_state` and `pr.kind` may each be absent independently while `pr` is present.

```json
"pr": {
  "number": 1234,
  "url": "https://github.com/anthropics/claude-code/pull/1234",
  "review_state": "pending"
}
```